**Create Enrollment URL on Google Cloud (Anthropic managed)**

Create Enrollment URL, in the beta User Profiles API, has an example request for Google Cloud (Anthropic managed). It goes to `claude.googleapis.com`, includes the Google Cloud project in the path, and takes its Bearer token from gcloud application-default credentials:

```bash
curl https://claude.googleapis.com/v1/projects/$ANTHROPIC_GOOGLE_CLOUD_PROJECT/locations/global/claudeOrganization/invoke/v1/user_profiles/$USER_PROFILE_ID/enrollment_url \
    -X POST \
    -H 'Content-Length: 0' \
    -H 'anthropic-version: 2026-10-21' \
    -H "Authorization: Bearer $(gcloud auth application-default print-access-token)"
```

The endpoint's purpose is a link that sends a profile's end customer to the Verification Portal from Claude Platform on AWS; the Claude API calls for an action URL instead.